Writing a single response parser for all calls to `auth.claude.com` is the next ticket for the developer of a knitting-pattern editor. The draft decodes JSON and lowercases the error field, which assumes that both always exist.

The parser should open with one question: does the body have an `error` that is a string? In Claude Platform OAuth (in beta), this applies to the pushed authorization request (PAR), token, and revocation endpoints alike.

- **Yes:** branch on the `error` value and read `error_description`. Most revocation refusals look like this, with HTTP 400.
- **No:** decide by the HTTP status.

Two cases land in the second branch. The body might not be JSON at all, so decoding has to be allowed to fail. And a status-only revocation refusal that is JSON has an object in `error`, so finding the key isn't enough and the type must be checked.